The ticket routing guide is one of Anthropic's five production guides to common use cases on Claude Platform. It covers best practices for using Claude to classify customer support tickets and to route them. The guide addresses doing this work at scale, and it is separate from the customer support agent guide, which is about building chatbots.